**Q: My pull request is still a draft. Is that why the Claude Approvals check hasn't shown up?**

That is one known cause. Claude Approvals, the GitHub pull request check that reports who still has to approve, doesn't appear while a pull request is a draft. Mark the pull request ready for review to get the **Claude Approvals** check.

Should the check still be missing once the pull request is out of draft, look at the policy file next. Approvals reads it from `.claude/approvals.yml` in the repository's root, on the default branch, and the file needs `version: 1`.